Weeks before a trade show, Kenji is ordering printed cards for his survey-analysis product. He has submitted its MCP server to Anthropic's directory, wants the cards to point at its page in Claude, and is tempted to guess the address.

A directory connector, an MCP server listed in Anthropic's directory after review, gets a permanent listing URL after publication, built from an identifier called the slug:

```text
https://claude.ai/directory/connectors/SLUG
```

For instance, `https://claude.ai/directory/connectors/dovetail` opens the Dovetail listing with its description and screenshots.

Kenji should hold the print order, because a developer receives the slug when the submission is approved. From then on the slug can't change. That makes the URL stable enough to print once the connector is published, and it also means he can't swap in a different slug if he renames his product later.